The Delete Session Resource endpoint of the Claude API (`DELETE /v1/sessions/{session_id}/resources/{resource_id}`, in beta for Managed Agents) lists three headers, and each is marked optional:

- `anthropic-version`, a string
- `anthropic-beta`, an array of AnthropicBeta values
- `anthropic-workspace-id`, a string

Of the three, only `anthropic-beta` is typed as an array. The other two each hold a single string.